**Q: I'm a Claude Tag admin, not an Owner. I added a User-level colleague as a channel manager and she shows "Not in effect." I thought the level change was automatic?**

For a Claude Tag admin, it has an extra requirement. The channel manager role, available on the Enterprise plan, works only on the **Custom roles** access level. Adding a member on the User or Claude Code user level normally moves them there, but when a Claude Tag admin does the adding, the move also needs **User Management** set to **Can manage** on the admin's own role.

Without that permission, your colleague is still added as a manager of the Slack channel. She shows **Not in effect** until her access level is changed on the Members page.